Halfway through a session in the Claude Desktop Code tab, technical writer Ingrid realizes she added last year's docs folder by mistake. She would like to drop it without starting over.

On Claude Desktop v18.57950.1 or later, she can. She opens the session details panel, finds the **Environment** card, right-clicks the added folder's name, and selects **Remove folder**.

Removal doesn't put the folder out of reach. Claude can still reach a folder that was removed, or one that was never added, through routes such as:

- a parent folder that is in the session
- the `permissions.additionalDirectories` setting
- Auto or Bypass permissions mode

If the old docs folder sits inside another folder in Ingrid's session, for example, Claude can still get to it through that parent.